**Scripting the MCP Inspector web backend without a surprise token**

A script that launches the MCP Inspector web client benefits from knowing the session token in advance, because the backend otherwise protects its `/api/*` routes with a per-launch one. To fix the token at a chosen value, set the `MCP_INSPECTOR_API_TOKEN` environment variable. Removing the check altogether is also possible, with one firm condition: nothing else may be able to reach the port on that machine. The variable that disables the check is `DANGEROUSLY_OMIT_AUTH`, set to `true`.